**Q: I'd guess the addresses at the top of the tres-export-3rd-party-contacts workbook are the ones with the biggest money flows. True?**

True. Once duplicates are merged, this TRES Finance plugin skill sorts the addresses by total fiat volume, which is inflow plus outflow, in descending order. The ranking uses fiat value, not the number of transactions.

The skill's reasoning is that this puts the most active counterparties first, and those are typically the ones a user will want to label first. Both tabs of the workbook, "Contacts" and "Address details", follow the same order, with the total shown in the Total USD column of the details tab.